An amateur astronomy society publishes a seasonal sky guide, and its Go chatbot hands that guide to Claude when members ask what is visible tonight. The developer wants the uploaded copy to lapse by itself after the 120-day observing season.

The Files API, which stores a file for later Claude API messages to reference, supports a lifetime. In the Go SDK (1.65.0 or later, through `client.Files` with no beta header), it is the `ExpiresInSeconds` field of `anthropic.FileUploadParams`. The value is a whole number of seconds from 3,600 (1 hour) to 7,776,000 (90 days), so 120 days is out of range and 90 is the ceiling:

```go
ExpiresInSeconds: anthropic.Int(7776000),
```

The clock starts at the upload, not at the season's opening night, and the value can't be changed later. Expiry also isn't a guaranteed-deletion control.